**Fast mode for Azure-hosted deployments**

Teams that run Claude through deployments hosted on Azure got a way to use fast mode with Claude Opus 5.5. Anthropic announced this alongside the end of the fast mode research preview for that model, stating that Opus 5.5 fast mode now extends beyond its earlier availability. The platform it reached, for those Azure-hosted deployments, is Claude in Microsoft Foundry.